**Q: I keep seeing LlamaParse in the Claude marketplace. What is it, and can I just add it and go?**

LlamaParse is a plugin in the Claude marketplace that connects Claude to the LlamaParse service. Once connected, Claude can read documents, search them, and pull structured data out of them. The plugin's tagline describes the goal as "Turn your documents into agent-ready context for Claude," meaning material in a form that Claude can work with while carrying out a task.

Adding the plugin is not enough by itself. The listing states one prerequisite: you need a LlamaParse account in order to use it.